**A colleague told me the Helix GenoSphere plugin for Claude exposes five tools. Is that correct, and what are they called?**

Your colleague has it right. The Claude marketplace listing for Helix GenoSphere shows five tools:

- `get_variant_frequency`
- `check_gene_availability`
- `get_dataset_overview`
- `search_concepts`
- `get_patient_count`

These are the tools of a plugin that brings the Helix GenoSphere™ clinico-genomic dataset into Claude. Separately from the tool names, the listing states what the plugin can do: query gene-level carrier counts and pathogenic variants, determine target genes on curated panels, search standardized vocabularies of conditions, drugs and labs, and obtain privacy-protected patient counts for any concept.